Priya maintains the billing code for a small online shop, and she has asked Claude Code to adjust how refunds are calculated. The conversation scrolls past with descriptions of edits, but she wants to see the actual lines changing in her files while the work happens.

Claude Code has a panel for this. In fullscreen mode, she types:

```
/diff
```

A diff panel opens beside the conversation. A diff is a view of what has changed in files, and this one lists her uncommitted changes, the edits not yet saved as a commit, as Claude makes them. If Claude adds a line to `refunds.js`, the panel shows that file with one added line.

The condition is fullscreen mode: the panel is described as opening when `/diff` is toggled there, next to the chat she is already reading.